`curl` can call the Claude Messages API using `ant` CLI credentials by embedding `ant auth print-credentials --access-token` in a command substitution, the `$(...)` syntax that inserts a command's output into the line. Three headers accompany the JSON body: `Authorization`, `anthropic-version` and `content-type`.

```bash
curl https://api.anthropic.com/v1/messages \
  -H "Authorization: Bearer $(ant auth print-credentials --access-token)" \
  -H "anthropic-version: 2026-10-21" \
  -H "content-type: application/json" \
  -d '{
    "model": "claude-opus-5-6",
    "max_tokens": 256,
    "messages": [{"role": "user", "content": "hi"}]
  }'
```

The request depends on a prior `ant auth login`. In CI, authenticate with Workload Identity Federation.